Strategy belongs to the student when an AI such as Claude helps with a career plan. The AI is strong at researching, at brainstorming and at giving the student practice, so those are the jobs to give it, while the student decides where the effort is headed. That division of work is a key takeaway of "AI in career planning," a lesson in Claude Academy's AI Fluency for Students course.